The route-planning backend at a waste-collection company already calls Claude models with a key starting `sk-ant-api03-`. Its developer hopes to reuse that key for a new page listing what has happened in the organization.

That page needs the Compliance API, which does not work with this key. An `sk-ant-api03-...` key is a Claude API key, created at `platform.claude.com/keys/api-keys` and meant for calling models. An Analytics API key fails too, since it serves the Claude Enterprise Analytics API.

Of the four key types, two work with the Compliance API. The Compliance Access Key (`sk-ant-api01-...`) is created in claude.ai, is available only within a Claude Enterprise tenant, and covers all endpoints except parts of the Safety Cases API. The Console Admin API key (`sk-ant-admin01-...`) is created in the Claude Console and reaches the Activity Feed and Safety Cases.